**The "GS/MS/JPM standard" and the checks beside it**

Investment banking quality, labeled the "GS/MS/JPM standard", is one requirement that each slide of a strip profile (a pitch book company profile) has to meet. Six others accompany it: cited sources, consistent scaling in $mm or $bn without mixing, real data in place of placeholder text, charts that render correctly, uniform fonts and colors, and no overflowing or cut-off text. Together they make up the all-slides quality checklist of fsi-strip-profile, a skill in the investment-banking plugin within Anthropic's anthropics/financial-services repository.